Claude Sonnet 5.6 accepts two kinds of input, text and images, and produces one kind of output, text. A request can therefore combine written instructions with pictures, and visual understanding is among the model's typical uses. The context window that holds this material is 1M tokens. Whatever mix is sent, Claude Sonnet 5.6 answers in text, with a max output of 128K tokens on the synchronous Messages API.